**Questions and answers for administrators: mobile app access to a Claude organization**

*Who can change whether members use the Claude mobile apps with an organization?*
Owners can, provided the organization is on a Team or Enterprise plan. They can restrict or block members' access to the organization from the mobile apps.

*Where is the control?*
It is the Mobile app restriction menu, found in Organization settings.

*Is anything blocked if an owner never touches the menu?*
For most organizations nothing is, because the initial value is No restriction. One group is treated differently: organizations enabling HIPAA for the first time starting December 2 have Block all mobile apps as their initial value.

*Can the restriction be set below the level of the whole organization?*
Enterprise plans allow that, as each custom role can be given the setting as well.

*Does blocking the mobile apps stop a member from using Claude on a phone altogether?*
It does not. A member who opens Claude on the web in a phone's browser is not affected, because the setting has no effect on Claude on the web.

*What about Claude Desktop?*
Claude Desktop is not affected by the Mobile app restriction setting either.

*Will push notifications stop once a restriction is applied?*
Owners should not count on that, since push notifications may still arrive.